A skipped tool call, in the Claude API's Resumable Messages beta, is a call that meets two conditions: it has no result, and it comes before a `fallback` block in the same `assistant` message. The `fallback` block marks where another model took over a refused turn. The API skips every such call. If the call is a complete block, it still goes back in `messages` as received.